A tester for a travel-itinerary app registered once through the Claude connector and wonders whether returning travelers will land in the same account or a duplicate.

The test for sign-up from your connector, a beta feature, covers three paths on the connector's test page on claude.ai:

1. **New user:** Click **Connect**, click **Continue with Claude** in Claude's dialog box, and complete the connection. The pages should match those on the test server.
2. **Signing back in:** Log out of the product, click **Test again** on the test page, choose **Continue with Claude**, and finish connecting.
3. **From the login page:** Log out again, click **Test again**, then **Use a different login**. The product's login page should appear. Click its Claude sign-in button and complete the connection.

The second and third paths should both reach the account created in the first.